After a server crash, one customer of a coffee roaster found 200 bonus points on her account instead of 100. The loyalty assistant runs on Claude Managed Agents (beta), and its Python client is built on Anthropic's reference custom tool loop, the asynchronous client loop that can reconnect and restart.

The double credit follows from how that loop recovers. A tool that was in the middle of running when the process died is executed again after the restart, so every custom tool it drives must be safe to repeat. The points had been added once before the crash, and the second run added them again.

The repair belongs in `call_tool`, the function the developer writes:

```python
async def call_tool(name, input):
    if await already_credited(input["order_id"]):
        return "Points already credited."
    await credit_points(input["order_id"])
    return "Points credited."
```

`already_credited` and `credit_points` are the roaster's own functions.